### Each project is small, yet the list says "too many sessions"

**Q:** I pass three projects to `project_ids[]` on the Compliance API remote session list. Each has about 2,000 sessions, well under 5,000. Why the 400?

**A:** The 5,000 limit counts the named projects together, and yours total about 6,000. `GET /v1/compliance/apps/sessions/remote` in Claude's Compliance API then returns this `invalid_request_error`:

```text
The projects in project_ids[] have too many sessions to list by project. Send fewer projects, or list without project_ids[]: each session names its project in claude_project_id.
```

Send one or two of your projects per request so that the total stays at 5,000 or below. When a request names a single project, the second sentence begins `List without project_ids[]`. Listing without the filter works too, but that list leaves out some sessions.